A QA tester has just copied two values from the Claude Console while setting up a connection to a private server. She has both ready and wonders why Claude asked for only one of them.

She is using `/create-docker-mcp-tunnel` from the mcp-tunnels plugin, and the value Claude did not request is the MCP tunnel token. The token is a secret that authenticates the outbound tunnel connection, so the command tells Claude to ask only for the Domain and not to have the user paste the token into the chat. That keeps it out of the transcript.

She has two ways to supply it herself. She can paste it into the `.env` file in the deployment directory, or she can export it in the shell that will run Docker Compose:

```bash
export TUNNEL_TOKEN='eyJ...'
```